An IT helpdesk bot collects diagnostics from employee laptops, which takes minutes. When an exception strikes during that pause, the saved history ends with a tool call that has no answer, and the developer has been patching it by hand.

The bot uses async tools on the Claude Messages API. Claude calls the `wait` tool when it needs a late result, and the application holds that call, leaving it unanswered until a result is ready. Saving the response before the hold creates the gap.

Anthropic's example Python loop stores a response in `messages` only once each of its calls has a result, so an error during a hold can't leave a call unanswered. A held wait call isn't in `messages` when that loop stops, so it needs no answer. An application that does store the response earlier must answer the wait call when ending calls, preferably with `A result arrived.`